A support engineering manager tracks bugs in Jira and wants evidence on whether tickets close faster when the AI coding assistant is involved.

Kashyap Coimbatore Murali's Claude Code ROI guide sketches this by comparing MTTR, the average bug resolution time, with and without Claude. Its pseudocode joins Jira data with Claude Code usage, treating work as bug-related when the prompt contains "bug" or "fix" or the session's issue ID appears in the bug data:

```
bugData = loadFromJira("bugs_resolved.csv")
claudeUsageForBugs = filter(
  claude_code.user_prompt contains "bug" OR 
  claude_code.user_prompt contains "fix" OR
  claude_code.session metadata.issue_id in bugData.issueIds,
  group by (developerId, issue_id)
)
mttrWithClaude = avg(bugData.resolutionTime where bugData.issueId in claudeUsageForBugs.issue_id)
mttrWithoutClaude = avg(bugData.resolutionTime where bugData.issueId not in claudeUsageForBugs.issue_id)
improvementRatio = mttrWithoutClaude / mttrWithClaude
```

The improvement ratio is MTTR without Claude divided by MTTR with Claude, so a value above 1 means the Claude-assisted bugs were resolved faster on average.